Before announcing command-line sign-in to the engineers of a hotel housekeeping app, the administrator of their self-hosted Claude Managed Agents server wants her own checklist complete. The identity provider is already listed under `auth.issuers` in the settings file, in what is called an issuer entry.

Three actions belong to her. She registers a native ("public") application in the identity provider. She adds two fields to the issuer entry:

```yaml
login_client_id: 0oa1b2c3d4e5f6g7h8i9
login_scopes: [openid, cma-server.access]
```

Then she restarts the servers.

The values shown are examples. `login_client_id` connects the entry to the application she registered, and `login_scopes` lists the scopes that her provider needs to issue a token whose `aud` claim is in the entry's `audiences` list. After the restart, the remaining steps fall to each developer: run `cma-server-admin login` and set `ANTHROPIC_BASE_URL` for the `ant` CLI.